Hanna's logistics company writes many different API replies into a single log stream. She is adding a parser that has to recognize which entries confirm that a bulk Claude job was removed, and so far she has been guessing from the shape of the JSON.

The reply labels itself, so guessing is unnecessary. When a Message Batch is deleted through the Claude API with `DELETE /v1/messages/batches/{message_batch_id}`, the response is a `DeletedMessageBatch` object. Its `type` field names the deleted object type, and for Message Batches the value is always `"message_batch_deleted"`.

```json
{
  "id": "msgbatch_013Zva2CMHLNnXjNJJKqJ2EF",
  "message_batch_id": "msgbatch_013Zva2CMHLNnXjNJJKqJ2EF",
  "type": "message_batch_deleted"
}
```

Her parser can compare `type` with that exact string and then take the batch's ID from `message_batch_id`, which is the field to use in place of the deprecated `id`.